**A Zoom App OAuth flow in order, from redirect to stored token**

This sequence follows the Node.js examples in the Zoom Apps security guide of the partner-built Zoom plugin (anthropics/knowledge-work-plugins).

**1. Before the redirect, create a PKCE pair.** PKCE (Proof Key for Code Exchange) prevents authorization code interception attacks, and the guide says all Zoom Apps OAuth flows should use it. The verifier is 32 random bytes in hex, and the challenge is its SHA-256 hash in base64url.

```javascript
const crypto = require('crypto');
const verifier = crypto.randomBytes(32).toString('hex');
const challenge = crypto.createHash('sha256')
  .update(verifier)
  .digest('base64url');
req.session.codeVerifier = verifier;
```

The `code_verifier` is kept in the server-side session and never leaves the server. Only the challenge is sent to the frontend or placed in the OAuth redirect URL.

**2. Also before the redirect, generate `state`.** This random value protects against CSRF (cross-site request forgery).

```javascript
const state = crypto.randomBytes(16).toString('hex');
req.session.oauthState = state;
```

**3. On the callback, validate `state` first.** A mismatch ends the request with HTTP 403, and the token exchange proceeds only after a match.

```javascript
app.get('/auth', (req, res) => {
  if (req.query.state !== req.session.oauthState) {
    return res.status(403).send('Invalid state - possible CSRF attack');
  }
  // Proceed with token exchange
});
```

**4. After the exchange, save the tokens.** The guide's Redis example uses the `ioredis` package and writes the tokens as a JSON string under a key built from the Zoom user ID. Passing `'EX'` with `tokens.expires_in` makes the entry expire automatically along with the token.

```javascript
const Redis = require('ioredis');
const redis = new Redis(process.env.REDIS_URL);

async function storeTokens(zoomUserId, tokens) {
  await redis.set(
    `zoom:tokens:${zoomUserId}`,
    JSON.stringify(tokens),
    'EX', tokens.expires_in // Auto-expire with token
  );
}
```